**Does a 400 from Claude's Workload Identity Federation token endpoint mean my JWT is bad?**

No, a `400 invalid_request_error` from `POST /v1/oauth/token` points at the request body. Workload Identity Federation (WIF) trades a JWT from your identity provider for a short-lived Anthropic token, and the endpoint reports failures in the standard Claude API error shape. The 400 has three causes:

- `federation_rule_id` is malformed. It should be a tagged ID beginning with `fdrl_`.
- A required field is missing. The required fields are `grant_type`, `assertion`, `federation_rule_id` and `organization_id`.
- `workspace_id` is present but is neither a well-formed `wrkspc_...` ID nor the literal `default`. The response message names the expected format. `default` still works but is deprecated.

A denied JWT comes back as `401 authentication_error` instead.